**Q: New to the Claude API. Why would a smaller model make my app respond faster, and when does that help?**

A smaller Claude model such as Sonnet or Haiku usually writes output tokens faster than Opus. A task's time has two parts: a fixed cost that every call pays, and the time spent generating output. A faster writer shortens the second part, so it helps on tasks where most of the time goes to writing.

The desk agent in a Claude Cookbook latency eval (November 2, 2026) fit that profile. On Opus 5.5 at medium effort, output tokens added 5.6s to the average task and calls added 1.9s. On Sonnet 5.5 at medium, tokens added 3.7s. Check token counts too, because a smaller model may write more for the same job.